**How many seconds to pause before resending a project tags call**

A retry loop around project tags calls (a beta feature of the Claude Admin API) needs to know whether to sleep and for how long. The answer comes from the response. When the status is `429`, the server states the delay as a number of seconds, and the loop should wait that long before trying again. The header that carries the number is `retry-after`. A `503` is handled differently: its rule is to send the request again.